A platform engineer finds three kinds of waste in her payments-debugging agent built on Claude. Each request lists 60 tool definitions, carries logs that Claude finished with long ago, and holds failure rates for 30 services when only the worst few matter. She assumes that she must pick a single fix.

She can use all three features in one agent, because each cuts something different from what Claude reads. Tool search keeps most of the 60 tool definitions out until Claude looks a tool up. Context editing, which is in beta, clears the logs that Claude no longer needs by replacing the oldest tool results with a short note once a request passes a chosen token count. Programmatic tool calling has Claude write code that calls the tools, so Claude receives only the 3 services that fail most.

She starts with the feature that matches her largest share of tokens and then adds the other two.